**Decision guide: rotate, replace, disable or delete a CMEK on Claude Platform**

A customer-managed key (CMEK) lives in your own key management service, and Anthropic encrypts a Claude Platform workspace's data with it. Enterprise Frontier Safeguards, currently in beta, is one way to get the feature. Four operations on a key have very different results, so match the operation to the goal.

**You want fresh key material.** Rotate within the same key. The Claude Console needs no change at all.

**You want a different key.** Attaching a key to a workspace is permanent, so the existing workspace can't swap one key for another. Create a new workspace, attach the new key there, and move your traffic over.

**You want to cut off Anthropic's ability to decrypt, and may want it back.** Revoke or disable the key. Once it stops working, Anthropic can't decrypt what it protects until you re-enable it or restore Anthropic's access. Two costs come with this choice: requests that fail during the interval are not retried afterward, and retention periods continue to run the whole time.

**You are considering deleting the key.** Deletion can't be undone. A revoked or disabled key has a way back through re-enabling it or restoring access, while a deleted key has none.

| Goal | Action | Point to remember |
| --- | --- | --- |
| New material | Rotate in place | No Console change |
| Another key | New workspace | Traffic must move |
| Suspend decryption | Revoke or disable | Recoverable |
| Remove the key | Delete | Irreversible |